The Government Entities provision for Specialized Access in Anthropic's Cyber Verification Program lets a government entity satisfy three security requirements through an existing authorization. The qualifying authorization is a FISMA Authority to Operate with an annual independent Inspector General assessment against NIST SP 800-53, or an equivalent national scheme. It satisfies Managed Devices and Malware Protection, Background Checks, and Incident Procedure. Every other requirement continues to apply to the entity.